"Which customer actually said that?" A sales VP asks this whenever a slide claims that buyers are unhappy with onboarding. The analyst who built the slide needs real words from real calls, not a paraphrase.

Rippit, a data platform plugin for Claude, is built so that each finding links back to the rows behind it. That link lets Claude quote the exact ticket, call or document that supports a result. Claude can also use Rippit to read full conversations and pull the verbatim quotes behind a finding. When the analyst ran the onboarding analysis through Rippit, the conclusion stayed tied to its underlying records, so she can ask Claude to retrieve the call where a buyer complained and quote the buyer's words directly.